Before buying servers, Mei checks a plan for her birdwatching-log agent. It will use Claude Models on Google Cloud (Anthropic managed), run its sessions on her club's own machines, and remember which species each member has already spotted.

The last two goals conflict on that platform. Recall between conversations comes from Claude Managed Agents memory stores, which Claude Models on Google Cloud (Anthropic managed) offers in beta for all models. The exception is sessions on self-hosted environments, where memory stores aren't supported.

Since the sighting history matters most to her, Mei plans those sessions on an environment that isn't self-hosted. Her memory store calls will carry the beta header `agent-memory-2026-07-22` alone, because adding `managed-agents-2026-04-01` to the same call returns a 400 error on this platform.